**What the ping test needs: one pod name and one pod address**

To ping one self-hosted Claude Managed Agents sandbox from another on Kubernetes, you need the first pod's name and the second pod's address. Not every pod is suitable. Both must be running, and neither may have had a session run a command in it. An agent without tools gives you suitable pods: open two sessions with it and message each one. To see the pods and their addresses, filter by the sandbox label with `kubectl -n cma get pods -l anthropic.com/role=sandbox -o wide`.